**Comparison: Claude in the Nevis product and Claude inside the Nevis company**

Nevis (Nevis Wealth) is an AI platform that helps financial advisors automate administrative tasks end-to-end. Anthropic's case study lists it as a small financial services company located in Europe and using the Claude Platform. It serves US wealth management firms, whose Registered Independent Advisors collectively manage more than $50 billion in client assets. Nevis uses Claude both in what it sells and in how it works.

| | In the product | Inside the company |
|---|---|---|
| Users | Financial advisors at customer firms | Nevis's developers and operations team |
| Meetings | AI Meeting Agents create transcripts, correct speech-to-text errors and generate client meeting summaries and notes | Internal meeting intelligence and customer call preparation |
| Writing | Smart Emails drafts context-aware messages that draw on meeting history and adapt to each advisor's style | Product spec drafting |
| Other work | Smart Tasks creates task items with titles, subtasks, descriptions and assignees | Claude Code handles rapid code generation, refactoring and first-pass PR (pull request) reviews |
| Search | Document search and analysis across client data and communications | RAG-based (retrieval-augmented generation) search across documentation and customer call notes |

On the internal side, quasi-no-code tools like n8n give the operations team the same Claude APIs that developers use.

For the product, Nevis selected Claude Opus 4.5 and Claude Haiku 4.5, and it uses Claude models in its production agentic pipelines. CPO Philipp Burda said the agents' work demands both strong logical reasoning and deep finance domain expertise. "Anthropic's models excel at both," he said, reporting that they outperformed other models on Nevis's internal, tailor-made evaluations. Those evaluations use synthetic datasets built to closely approximate advisers' day-to-day tasks and processes.